**How does my relay tell that a request came from a caller I allow? And does the relay's URL go inside `.proxied(...)` too?**

Use `headers` for the first and `baseURL` for the second. In Claude for Foundation Models (beta Swift package, OS 27 betas), the dictionary you pass to `.proxied(headers:)` is sent on every request, which gives your proxy something to check when it authorizes the caller. The address is not part of the auth value; it is its own argument to `ClaudeLanguageModel`:

```swift
ClaudeLanguageModel(
  name: .sonnet5,
  auth: .proxied(headers: ["X-App-Token": "..."]),
  baseURL: URL(string: "https://api.example.com/claude")!
)
```

A proxy that needs no headers gets an empty dictionary: `.proxied(headers: [:])`. The Claude API credential itself stays on the proxy, which adds it before forwarding.